Samir, a grant writer, added several budget sheets and drafts to a project in his organization's Claude app. He wants to open one of them in his spreadsheet program, but searching the app's data folder gets him nowhere.

His organization uses Claude Desktop on third-party (3P). In Claude Desktop 20.3155.0 or later, the files that users add to a project are by default in a folder for that project under `~/Claude/Projects/`, in the user's home directory. The same holds in Claude Desktop 19.56994.0 or later where project chats are on.

```bash
ls ~/Claude/Projects/
```

Samir should check his app version first, since the location applies only under those conditions and is only the default. `~/Claude/` is separate from the application-data directory, he can browse it directly, and it stays when the application-data directory is deleted.